Gradient Labs evaluated multiple AI models before choosing Claude to power the majority of its customer support platform for financial institutions. Dimitri Masin of Gradient Labs pointed to "Claude's ability to generate more natural, human-like, and authentic responses compared to other models." According to Anthropic's case study, that quality made Claude the company's primary choice for response formulation, intent classification, and reasoning over its knowledge graph.